**Three questions to answer before attributing requests on a cloud platform**

A developer who reaches Claude through a cloud platform and wants requests attributed to end customers has three questions to settle. Where will the customer records be created? Does an account or project need linking beforehand? Which part of a request holds the identifier? No single answer covers every platform, because the setup of Claude's user profiles feature is specific to each one. Amazon Bedrock expects the user profile ID in the body, while Claude Platform on AWS takes it in the `anthropic-user-profile-id` header.